**Questions and answers on building a shared custom layout in a Zoom app**

These answers reflect the immersive-mode example in the Zoom plugin (`partner-built/zoom-plugin` in anthropics/knowledge-work-plugins). Immersive mode is the Zoom Apps SDK Layers API feature in which an app decides where each participant's video appears.

**Who decides the layout when several people are in the meeting?**
The host does. Layout changes originate with the host and reach everyone else as a broadcast.

**What carries the changes?**
Socket.io carries them, running through the app's own backend.

**What does the message look like?**
The event is named `layout-change`. The host sends it with `socket.emit('layout-change', { participants: [...] })`, and each item in the array has five fields, for example `{ uuid: 'a', x: 40, y: 100, w: 580, h: 500 }`.

**What happens on the receiving side?**
All participants register a handler with `socket.on('layout-change', ...)`. It iterates over `layout.participants` and makes this call for each entry `p`:

```javascript
await zoomSdk.drawParticipant({
  participantUUID: p.uuid,
  x: p.x, y: p.y, width: p.w, height: p.h, zIndex: 1
});
```

The short names in the message differ from the SDK's parameter names: `uuid` becomes `participantUUID`, `w` becomes `width` and `h` becomes `height`. The stacking order is not part of the message, and the handler fixes `zIndex` at 1.

**What should an app use for animations?**
The plugin's performance tips name `requestAnimationFrame`.

**Where can a developer find a sample app and documentation?**
The example links to the GitHub sample app `zoom/zoomapps-customlayout-js` (https://github.com/zoom/zoomapps-customlayout-js). It also lists the Layers docs, found at https://developers.zoom.us/docs/zoom-apps/guides/layers-api/.